Restricting a secret to certain hosts says nothing about whether it may appear in headers or in the body. Claude Managed Agents (beta) handles those two choices separately on `environment_variable` vault credentials, where a placeholder is swapped for the secret at egress. Host scope comes from `allowed_hosts` within `networking`. Request-part scope comes from an optional sibling object with boolean `header` and `body` fields, named `injection_location`. That field is spelled `InjectionLocation` in the C# and Go SDKs and `injectionLocation` in the Java and PHP SDKs.